**Data and privacy: confirming the unified HIPAA configuration**

The Data and privacy page in Organization settings shows whether a Claude Enterprise organization has the unified HIPAA configuration applied. Look there for that specific status. An organization that was already on the Claude Code and Cowork (local mode) configuration may still see an older HIPAA label, and that label doesn't confirm the move to the unified configuration. Protected health information stays out of newly covered features until this check and the other applicable ones pass.